**Per-call breakdown for agentic evals**

A per-call breakdown records tokens, cost and timing for each model call and each tool call in an agentic eval, meaning an eval in which Claude works through a task over several steps using tools. It supplements the totals for the episode, which is one full run of a task. Episode totals alone are not enough, because they leave a slow tool indistinguishable from a slow model.